A team lead is about to review a junior developer's first Zoom meeting bot for Linux. He wants a short checklist of habits that keep such a program working when versions or conditions differ.

The Meeting SDK Linux guide in the partner-built Zoom plugin, from Anthropic's knowledge-work-plugins repository, lists four resilience patterns:

1. Always check `CanXXX()` before calling `XXX()`. The guide's own code calls `CanStartRawRecording()` before `StartRawRecording()`.
2. Have fallback authentication methods, in the order OBF → ZAK → password-only. OBF and ZAK are two kinds of token that a bot can supply when joining.
3. Detect capabilities instead of assuming them.
4. Use error codes to adapt behavior.

The guide's recording fallback shows the third and fourth together: when `CanStartRawRecording()` returns something other than `SDKERR_SUCCESS`, the bot checks `CanStartRecording(true)` and, if that succeeds, starts local recording.